**The `file` parameter of `claude://code/new`**

`file` is an optional parameter on `claude://code/new`, the deep link that opens Claude Code in Claude Desktop on macOS, Windows, and Linux. It is defined as the absolute path to a file to attach. The link accepts the parameter, but it is not currently supported for Claude Code sessions, so a link should not depend on it.

```
claude://code/new?file=%2FUsers%2Fme%2Fdocs%2Fnotes.md
```

The link's other parameters are `q`, for the text prefilled in the composer, and `folder`, for the working directory, which the user must confirm.